**Can I describe an audience in ordinary words and have Claude build the segment in Customer.io?**

Yes. With the Customer.io connector from the Claude marketplace, Claude can create segments from plain-English audience definitions. One prompt suggested in the connector's listing shows the idea: "Build a segment of users inactive for 90 days." The connector's listing names two related abilities. Claude can build and edit automations (also called campaigns), broadcasts, and newsletters, and it can inspect and update customer profiles and their attributes. Because creating a segment or updating a profile is a write, the listing says Claude names the account and workspace it will change and waits for your yes first.